**As an admin, can I stop my team's Claude Code from picking up a new model release before I've approved it?**

Yes. Claude Code 2.1.283 added two managed settings for this. The first, `availableModelsMatch`, changes how entries in the `availableModels` list are read: set it to `"exact"` and each entry permits only the model version it names, so a new release remains blocked until you add it to the list. The second, `deniedModels`, works from the other direction and blocks the specific models you name, even ones that `availableModels` would otherwise allow. Use the first to hold back unlisted versions and the second to rule out particular models outright.